An administrator on an Enterprise plan switched Claude off for the engineering Slack workspace, yet it's still answering in the on-call channel. The cause is how scope switches work in Claude Tag, which is Claude working in Slack. A scope is a workspace or a channel, and each has an enable switch: `Enable Claude Tag in this workspace` or `Enable Claude Tag in this channel`. Turning one off stops Claude Tag in that workspace or channel, but a scope beneath it that has its own On setting stays on until it's set back to `Inherit`. The on-call channel had been turned on individually. To bring it in line, she sets it to `Inherit` with the `Use inherited setting` link under the channel's enable switch. Per-scope switches are an Enterprise-plan capability.